A workshop room usually works from a single API key, so the resources of many participants need to be told apart. Anthropic's "Ship Your First Managed Agent" app does this by name: each agent, environment, skill and memory store includes a user-specific string in its name, plus a matching tag wherever the API accepts metadata. That string is generated the first time the app runs and stored in `.sre-state.json`, unless the user chooses one through `SRE_HANDLE` in `.env`. The workshop calls it the user's handle.